The `answers` object in a Claude Agent SDK reply to `AskUserQuestion` accepts two value shapes for a multi-select question, meaning one whose `multiSelect` field is `true` so that the user can pick several options. The value can be an array of the selected labels, or a single string with the labels joined by `", "`. Both forms below are valid:

```jsonc
// array of labels
{ "Which sections should I include?": ["Introduction", "Conclusion"] }
// joined string
{ "Which sections should I include?": "Introduction, Conclusion" }
```